`count_tokens` in the Claude API returns the token count for prompts and files, and it does so without running inference. In cost optimization work it provides a way to measure how large a prompt or file is in tokens, which is useful when a baseline cost has to be estimated from the code instead of read from usage history or measured with a paid baseline run.